**We translate our schema's field descriptions per customer language. Does each translation pay the compile cost?**

*Claude Opus 4.7, structured outputs, same fields for everyone. Only text like this varies:*

```json
{ "type": "string", "description": "Customer's city" }
```

```json
{ "type": "string", "description": "Ville du client" }
```

It doesn't. On Claude 5.5 and earlier models, including Claude Opus 4.7, the Claude API compiles a schema into a grammar and caches it for 24 hours from last use. That cache follows the schema's structure, and a change confined to `description` fields doesn't invalidate it. Your two versions differ only in `description`, so swapping one for the other is safe.

A structural difference is another matter. If one locale adds a property, that structural change invalidates the cache, and the first request with the new schema has extra latency.